Sofia coordinates a small editorial team in Lisbon and is preparing a proposal to buy Claude seats for her editors. She found a dollar figure in a US billing example and planned to run it through a currency converter to get her budget.

That shortcut can give the wrong number. For the Claude Team plan, pricing, currency, and tax handling vary by region, and the amounts in Anthropic's Team plan billing examples are for US customers and exclude applicable taxes. To see what applies to her, Sofia should visit claude.ai/upgrade, which shows current pricing for a customer's location. She should build the proposal from the price shown there. Because prices and plans are subject to change at Anthropic's discretion, it makes sense for her to check claude.ai/upgrade again shortly before the purchase if approval takes a while.